`semrush-backlink-audit` is a skill included in Semrush Skills - Automations.app, a Claude marketplace plugin for planning Semrush SEO workflows. As the listing describes it, the skill reviews findings from Semrush Backlink Audit. During that review it separates signals that are suspicious from evidence that requires escalation to an expert.